No fixed reset moment governs Claude API rate limits. Capacity that an organization has consumed flows back continuously, and it stops growing once it reaches the organization's maximum limit. A developer looking for the instant at which the rate limit allowance resets will not find one, because the Claude API does its rate limiting with the token bucket algorithm.